The `onboarding` skill of the Claude for Manufacturing plugin runs an offset self-check. It finds one event recorded in two plant systems, converts both timestamps into a single zone using the timezones the user declared, and compares them. If the comparison shows a skew and the user insists the declared configuration is right, the skill tells Claude: "Report the skew; do not override it." The stated reason is that the observed data is evidence, while the declaration is a claim.